Work emails, phone numbers, individual LinkedIn profiles and CEO, CFO, founder or owner contacts are all person-level details used for outreach. When a user explicitly requests them for a chosen set of companies or buyers in Grasp, the Grasp plugin for Claude turns to its finding-contacts skill, one of the six skills that the plugin lists.